`anthropic.Anthropic()` and `AnthropicVertex` split the Python SDK work for Enterprise Frontier Safeguards (EFS, in beta) on Claude Models on Google Cloud (Google managed). The first creates and retrieves end customers' user profiles. The second sends their messages, and it requires the SDK's Google Cloud support, the platform's project ID and a region where the platform saved a bucket.

```python
import anthropic
from anthropic import AnthropicVertex

profiles_client = anthropic.Anthropic()
messages_client = AnthropicVertex(project_id=project_id, region="us")
```